Someone on Claude for Government who wants to know how much allowance they have spent, and when it comes back, has two places to look. In Claude Desktop, provided the version is 4.23118.0 or later, the figures appear under **Your usage limits** in **Settings > Usage**: the 5-hour window is listed as **Current session**, and the 7-day window is listed as **Weekly limit · All models**. The other route uses a browser: sign in to the Claude for Government web portal and select the **Usage** tab.